Claude Code and the Claude Agent SDK resolve login profiles the same way as the Anthropic CLI (`ant`), whose `ant auth login` command stores an OAuth profile on disk. An exception applies only when two conditions hold together: `CLAUDE_CONFIG_DIR` is set, and that directory has a profile of its own, one named `claude-code-` followed by eight characters. If either condition is missing, the shared resolution stays in force.